**I've sketched my Claude support bot's ideal chat as bullets like "customer asks about coverage, Claude answers." Is scripting real sentences overkill?**

It isn't overkill. Anthropic's customer support agent guide uses summary bullets for its own car insurance example, but it suggests that for your use case you might find it useful to write the actual words of the interaction. Full dialogue gives you a sense of three things: the ideal tone, the response length, and the level of detail you want Claude to have.

Try replacing "Claude greets the customer" with the greeting you would want a customer to read. You will have to choose how warm it sounds and how long it runs, and the bullet left both of those choices open.